**Why is the thinking text empty in my Claude stream?**

*Hi all, I'm streaming from Claude Opus 5.6 with the Claude API TypeScript SDK and `thinking: { type: "adaptive" }`, but I never see any thinking text. Is my event handler broken?*

The default explains it. The `display` field inside `thinking` controls whether thinking text is returned, and it defaults to omitted on Claude Fable 5/5.1/5.2, Mythos 5/5.1/5.2, Opus 4.7 and later, and Sonnet 5 and later. With that default the thinking text is empty. Opt in to summaries with `display: "summarized"`:

```typescript
const stream = client.messages.stream({
  model: "claude-opus-5-6",
  max_tokens: 64000,
  thinking: { type: "adaptive", display: "summarized" },
  messages: [{ role: "user", content: "Analyze this problem" }],
});
```

Then read `event.delta.thinking` from `content_block_delta` events whose `event.delta.type` is `"thinking_delta"`.